Matching disks to sessions by hand in a spreadsheet has taken an afternoon, and the operator of a wind-farm inspection-report agent still isn't sure which ones the upgrade endangers.

The dispatcher, which manages an environment's sandboxes in self-hosted Claude Managed Agents, logs the answer. An upgrade on Kubernetes from 0.16.0 or earlier can permanently delete the `/workspace` volumes of sessions that were deleted or lost in a restore. While the old release is still up, run this once per environment, replacing `cma` with that environment's namespace:

```bash
kubectl -n cma logs deployment/cma-dispatcher --since=6m \
  | grep "could not check the claim's session" | grep "403 Forbidden"
```

On every matching line, the session follows `session_id`. These lines get written every 5 minutes, so a missing session calls for waiting and rerunning the command. Needed files are then copied off with the operator's own Kubernetes tools.